Approving or denying a Claude permission prompt from a small piece of hardware is one of the things Anthropic's example maker device lets a user do. The device is a pet that feeds on permission approvals and interaction with Claude: asleep while nothing happens, awake once sessions start, and visibly impatient while an approval prompt waits. Anthropic built this desk pet on ESP32 and published it in the GitHub repository anthropics/claude-desktop-buddy.